The `aia-generation` skill, part of the AI Governance plugin in Anthropic's claude-for-legal repository, runs AI impact assessments. During its intake step it has Claude ask four questions about decisions and oversight. Does the AI output trigger an action automatically, or does a human decide what to do with it? If a human reviews the output, how often does that person actually change it? Do people affected by the outputs have an appeals or correction process? Is there a named owner who is accountable for the system's outputs?